**I keep picking a default model with `/model` in Claude Code, and every new session forgets it. What's going on?**

Start by testing whether you can write to `~/.claude/settings.json`. That is your user settings file, and Claude Code stores choices meant for new sessions there, including the default model you pick with `/model`. When the file is read-only to you, the choice holds for the session you're in and disappears when the next one starts. This happens, for example, when another tool generates the file or links it to a read-only copy.

There are two fixes. Put the key into the tool that produces the file, so the generated output carries it, or swap the file for one you have write access to.